**Someone in a meeting said "11 and 24 percent" about Claude calling search tools from code. What do those two numbers measure?**

They describe programmatic tool calling, in which Claude's code calls tools inside a code execution container. When it was added on top of basic search tools, performance improved by an average of 11 percent, and input tokens fell by 24 percent. The measurements come from agentic search benchmarks such as BrowseComp and DeepSearchQA, which test multistep web research and complex information retrieval, so quote them in that context and against that baseline of basic search tools.

Using the feature on the Claude API takes the code execution tool at version `code_execution_20260120` or later.